Deleting a line seemed the natural way to undo a setting. A developer of a greenhouse-monitoring agent removed the tool-permission line from its file, synced, and was told that nothing had changed.

With `ant apply` (Anthropic's `ant` CLI, 2.18.0 or later), a key inside a field of a Claude Managed Agents resource, such as a toolset's `default_config` or the `permission_policy` inside it, is changed or reset by writing out the full value wanted, even the default. Deleting the key or writing `{}` is the wrong way. For the `auto` policy:

```yaml
tools:
  - type: agent_toolset_20260401
    default_config: {permission_policy: {type: auto}}
```

If the key is deleted, `ant apply` can report no change and keep the old value. Any other update to that resource can then reset the key to its default without showing it in the plan. Deleting a `metadata` key, however, does remove it.